When a newer model comes out, a chief technology officer has to decide whether to switch her team's chat-based assistant right away or wait, and she looks for what other companies did. Firecrawl switched quickly. The startup uses Claude Tag, Anthropic's agent for team channels, in its Slack threads, and it moved Claude Tag from Claude Opus 5 to Claude Opus 5.5 within two days of the September release of Claude Opus 5.5. That model has a 1M-token context window. Anthropic's case study on Firecrawl gives three reasons for the move: Claude Opus 5.5 is faster, it does better work, and it costs less to run.